Content from outside a pull request's repository can reach the agent working on it in two ways. Public repositories on github.com can be fetched, and a GitHub search on github.com can surface results from the other github.com repositories that the organization added for the agent. The pull request's own repository is the starting point, with read and write access. These are the repository boundaries of a PR Steward session running in an Anthropic-hosted environment.